# Questions from a network team about Claude Desktop on 3P

**We imported the list exported from the app's Egress section. Is the allowlist complete?**

Not necessarily. In Claude Desktop on third-party (3P), the **Egress** list can skip the hosts for the local Microsoft 365 connector, for automatic plugin updates in local Code sessions, for **Sign in with Claude Console**, and for Import from claude.ai. If you use any of the four, add its hosts to the perimeter firewall yourself.

**We configured the local Microsoft 365 connector. What does it need?**

Allow `login.microsoftonline.com` and `graph.microsoft.com`, the wildcard `*.svc.ms`, and your tenant's own SharePoint and OneDrive hosts. For GCC High or DoD, take the hosts from the network hosts step of the local connector's setup.

**Why do our logs show connections to Ubuntu hosts that never passed through the proxy?**

They come from the virtual machine in which tasks run their shell commands, as it checks for security updates to its operating system. Those requests go out directly from the device without using your proxy. The agent egress allowlist, `allowedEgressHosts`, doesn't limit them either.

**We block the DigiCert hosts on Windows. Why did an install take several minutes?**

Check whether the rule silently drops connections to `ocsp.digicert.com`, `crl3.digicert.com`, and `crl4.digicert.com`. When the firewall gives no answer, an install can take that long, so change the rule to reject immediately. With the hosts blocked, Claude Desktop does install and run, but without the check on whether its signing certificates are revoked, and shell commands in tasks can take longer to start.